**Q: If something my Claude Managed Agents deployment depends on is gone, does the pause reason say what went missing, or is it one generic "not found"?**

It usually names the kind of thing. A deployment in the Claude Managed Agents beta that was auto-paused by a failed scheduled run reports the cause in `paused_reason.error.type`. A missing environment gives `environment_not_found_error`, a missing vault gives `vault_not_found_error`, and a missing file resource gives `file_not_found_error`. A skill that no longer exists gives `skill_not_found_error`; that skill is one referenced by the deployment's agent.

One value is less specific. `session_resource_not_found_error` appears when a referenced resource no longer exists and its kind was not reported. These values all mean "no longer exists", which is distinct from archived-dependency values such as `vault_archived_error`.